**Why didn't MCP simply mandate `offline_access` in the server's 401 response? That seems like the easiest fix for refresh tokens.**

It would misuse the header. Model Context Protocol proposal SEP-2207, created on 2026-02-04, relies on OAuth 2.1 Section 5.3.1, under which the `scope` attribute in `WWW-Authenticate` indicates "the required scope of the access token for accessing the requested resource." The `offline_access` scope expresses something else, namely a client's wish for long-lived access. An MCP server does not need it in order to grant access to a resource, so putting it in the 401 response would be semantically incorrect. The proposal therefore does not require it and tells servers they SHOULD NOT include it. The current MCP specification is authoritative for today's requirements.